# Upgrade guide: four Claude Code versions that changed worktree and background session errors

Several Claude Code behaviors around worktree isolation and background sessions depend on the version installed. Worktree isolation keeps a session's operations out of the repository's main checkout. Background sessions run without an interactive terminal of their own and appear as rows in agent view.

**v2.1.214, for a transcript reported missing.** On earlier versions, an unreadable folder in `~/.claude/projects` could make the transcript scan overlook a saved conversation. The result was the refusal `This session has no saved transcript` for a session that had in fact finished a response. Update to v2.1.214 or later, where the scan tolerates unreadable folders.

**v2.1.217, for network path spellings.** The worktree-isolation guard used to compare path text and nothing else. A file inside the checkout could therefore be addressed through a UNC share or a `/net` automount path without being blocked. On v2.1.217 and later, such a path is blocked when the session's checkout is on a local disk.

**v2.1.248, for conversations open in two places.** Earlier releases had one refusal of this kind, `already open in another running Claude session`. A conversation resumed in a terminal didn't count as open, so opening its row in agent view launched a second Claude Code process that wrote to the same conversation.

**v2.1.345, for git commands with an unclear target.** Before this version, a worktree-isolated session also had a command refused when Claude Code couldn't work out from the command's text where git would run. Four phrases identify that refusal:

* `verify`
* `verified`
* `computed at runtime`
* `hands text naming git to a shell`

Seeing any of them in the refusal means the fix is an update to v2.1.345 or later.